**Reviewer's checklist for a valuation drafted with the initiating-coverage skill**

The README of Anthropic's `anthropics/financial-services` repository describes its outputs as draft analyst work product staged for human sign-off, and says they are not investment advice. A reviewer can compare a Task 3 valuation from the equity-research plugin's initiating-coverage skill with what its workflow specifies.

- **Comps share price.** The enterprise value (EV) implied by the median peer multiple should have net debt subtracted to give implied equity value. That figure divided by shares outstanding is the implied price per share.
- **Deal set.** If precedent transactions were analyzed, expect 5-10 announced and closed M&A deals from the same industry, dated within the last 3-5 years and sized 0.5x to 2x the target. The model table has a median row under columns for date, target, acquirer, deal value, EV/Revenue and EV/EBITDA on an LTM (last twelve months) basis, premium and rationale.
- **Time basis.** Precedent EV is the target's LTM EBITDA times the precedent median LTM EV/EBITDA, while trading comps use NTM (next twelve months) EBITDA. According to the workflow, control premium and synergies typically put precedent multiples 10-20% above trading comps.
- **Football field chart.** Each method's low-to-high price range is one horizontal bar. Discounted cash flow (DCF) is blue, trading comps are green and precedent transactions are orange. The current price is a red dashed vertical line and the price target is a black solid one.
- **Recommendation block.** It should show a dated current price, a 12-month target, percentage upside or downside, a rating, the methodology with weights and the time horizon.
- **Catalysts and risks.** Catalysts need timing and supporting points. Downside and upside risks are listed separately, each with a low, medium or high probability and an estimated percentage impact.